A chemistry homework helper on Microsoft Foundry is meant to have Claude run a short program to check its arithmetic on a lab sheet the student uploaded. Every such request comes back with a 400, although ordinary chat works.

The cause is the hosting option. Foundry deployments are either Hosted on Anthropic or Hosted on Azure, and four features work only on the first kind: code execution, the Files API, Agent Skills in the Messages API, and programmatic tool calling. A Hosted on Azure deployment returns a 400 for each of them.

Switching the helper to a Hosted on Anthropic deployment solves the problem inside Foundry, where all four are generally available. The first-party Claude API and Claude Platform on AWS also offer them as generally available. Amazon Bedrock and Google Cloud Vertex AI are no way out, since they support none of the four.